**My MCP client opens an HTTP GET endpoint to receive notifications from the server. Is that still the way to do it in the 2026-07-28 spec?**

It isn't. In the Model Context Protocol (MCP) 2026-07-28 specification, the `subscriptions/listen` request replaces the previous HTTP GET endpoint. The client sends this JSON-RPC request to open a long-lived channel for notifications that fall outside the context of a specific request.

`subscriptions/listen` also ensures consistent behavior between the HTTP and STDIO transports, so the mechanism applies whichever of the two your client uses. To target 2026-07-28, send a request with `method` set to `"subscriptions/listen"` and name the notifications you want in `params.notifications`.